Markifact's Bing Webmaster Tools MCP, described in the Claude marketplace listing for the plugin Bing Webmaster Tools by Markifact, has a reporting side as well as a management side. The listing names five things that it reports on: Bing clicks, impressions, positions, crawl stats and keyword research. These reports sit alongside its actions, such as submitting URLs and sitemaps.